Calendly in Claude, as its Claude marketplace listing describes it, handles four scheduling jobs through "simple conversations." Users can create and update Event Types, share scheduling links, adjust availability, and book meetings. Event Types is written with capitals in the listing, and several of the listed tools, such as `event_types-create_event_type` and `event_types-update_event_type`, carry the same name.